**Scouting reports in parallel, then one ranking**

An amateur football league's app grades match footage notes for thirty teams. The developer's version handles teams one after another, then copies each grade into a final prompt and emails spreadsheets between steps.

A workflow in Claude Managed Agents (beta, header `managed-agents-2026-04-01`) is a program that an agent writes to run many agents and combine their results, and it handles each part of this. The program can run many agents at the same time, which is called fanning out, so teams are graded side by side. Each agent returns its result to the program, which can pass that result to another agent, such as one that builds the league ranking. The run's agents also work with the same files, in the session's sandbox, so the ranking agent can open the spreadsheets the graders worked with.